Admin API sensitive actions in a Claude Console organization come in three groups. People and access requests change who has access. Storage and encryption requests change where data is stored or how it's protected. Security and monitoring requests affect how the organization is protected or monitored. By default all of them are sent with an access token rather than an API key. That token needs the `org:admin` scope, except for the user profile `data_controls` request, which needs `user:developer` or `workspace:developer`.